**Research agent drowning in search results**

*Hi! My agent runs query after query and most of what comes back is noise that fills the context. Is there a Claude API feature suited to that?*

Try programmatic tool calling, in which Claude writes code that calls your tools from the code execution container. It requires the code execution tool at version `code_execution_20260120` or later. Agentic search and retrieval, where iterative querying and result filtering dominate the work, is one of its strong fits.

Two other workload shapes suit it equally. One is large tool results that can be filtered, aggregated or summarized before they reach Claude's context. The other is fan-out or parallel operations over many items, such as looking up 20 records or checking 50 endpoints.